A developer who needs to receive Zoom webhook events in Express.js, answer Zoom's Challenge-Response Check (CRC) and verify HMAC signatures can find a worked implementation in Anthropic's knowledge-work-plugins repository on GitHub. The path is `partner-built/zoom-plugin/skills/rest-api/examples/webhook-server.md`, inside the Zoom plugin's rest-api skill. The file presents its server as production-ready, and it names the webhooks skill as the place for fuller coverage of webhooks.